The Developer API key workflow in the Claude Console, which runs from clicking **Create key** to copying the secret and setting `ANTHROPIC_API_KEY`, applies to the Claude API. It is not the procedure for access through a cloud platform. A developer who uses Claude via a cloud platform skips these Console steps and completes the authentication steps defined for that platform.